**Limited personnel access to shared Claude chats**

Limited access is one of Anthropic's privacy protections for Claude's consumer plans: Free, Pro, Max, and Claude Code when used with those accounts. It governs the chats and coding sessions that a user has allowed Anthropic to use to help improve Claude. Under this protection, access to that data is restricted to a small number of personnel, and those people are the ones involved in model training.